An open-source maintainer, Kwame, posted a public link to a roadmap page that Claude Code built. Since then, Claude Code has begun asking for confirmation when he requests edits, and again whenever he has Claude answer someone's comment on the page. He didn't change any settings.

Sharing publicly is what changed things. The roadmap is a Claude Code artifact, a live web page on claude.ai published from his session. Outside `bypassPermissions` mode, once an artifact has been shared publicly, Claude Code asks at least once per conversation before changing it. It also asks before each reply to a comment on it, so five replies mean five approvals. In auto mode, the classifier reviews these actions in place of asking him. Kwame should expect the edit prompt to return in every new conversation that touches the page.